Anyone browsing platform.claude.com for the record of deployment decisions on Claude Opus 4.8 should switch domains. Anthropic publishes that record on www.anthropic.com, together with the safety evaluations of the same model. The full address is https://www.anthropic.com/claude-opus-4-8-system-card, and the document holding both the decisions and the evaluations is the Claude Opus 4.8 system card.